**We swapped a user's earlier Claude for M365 store in last week and now want to reverse it. I assume undoing merges everything, so she keeps both sets of chats?**

It doesn't merge them. On Windows, undoing the swap takes the earlier chats and skills out of the add-in again. It also takes out the chats and skills that she created or changed while the earlier store was in place, and you can't always put that work back.

Have her prepare before you touch any folders. She should download the transcripts she needs and save each skill to claude.ai with **Save to claude.ai** in the **Skills** menu, where that option is offered. A skill saved to claude.ai stays there after the undo.